**Q: I thought our managed MCP allow and deny lists only affected Code. Why did a local server I added under Settings > Developer stop working in Chat?**

Those lists used to apply to such servers only in Code, but Claude Desktop v6.6395.0 (2026-11-17) widened their reach. Since that release, Claude Code's managed `allowedMcpServers` and `deniedMcpServers` settings also apply in Chat and Cowork to local MCP servers added under Settings > Developer.

If the managed lists refuse your server, it stops after the update, and Claude Desktop shows a notice that says so. Look for that notice, then compare your server with the managed `allowedMcpServers` and `deniedMcpServers` values, since they govern it in Chat, Cowork and Code alike.